**MCP Tunnels (Claude API, organization endpoints)**

MCP Tunnels is a group of nine endpoints in the beta organization part of the Claude API reference, all rooted at `/v1/organizations/tunnels`. Every one of the nine is marked Deprecated. Five deal with tunnels and tunnel tokens: List Tunnels, Get Tunnel, Archive Tunnel, Reveal Tunnel Token and Rotate Tunnel Token. The other four deal with tunnel certificates: Create Tunnel Certificate, List Tunnel Certificates, Get Tunnel Certificate and Archive Tunnel Certificate.

```
/v1/organizations/tunnels
```